**Limiting where terminal commands can connect**

Aisha keeps a list of package hosts her developers' tools may reach, but shell commands run by the Claude Code command-line tool on their laptops still contact other sites.

In Claude for Government, the list in **Allowed network hosts** covers the command-line tool's sandboxed shell commands while **Shell command sandbox** is **On**. That setting, in the **Claude Code** category of the **Config** page, turns Claude Code's sandbox on or off and defaults to **Left to the device**. Setting it to **On** takes effect in the command-line tool on macOS, Linux, and WSL devices that can run the sandbox, and it holds sandboxed shell commands to the allowed hosts. On a device that cannot run the sandbox, shell commands can run outside it. During early access, the category appears once the agency has access.